Claude Console's Capabilities page (https://platform.claude.com/settings/capabilities) gives an organization admin two controls over the web fetch tool. The first is an off switch for the whole organization. While web fetch is off, any Messages API request that includes the tool fails with a 400 `invalid_request_error` stating that web fetch is not enabled. The second control applies while web fetch is on: the admin can set allowed or blocked domains for web fetch there as well.